A developer's batch service signs in to AWS as an IAM role and starts agent sessions without saying which role they should run under. He assumed there was one predictable default and wants to document it for his team.

No single default exists. For Claude Managed Agents on Amazon Bedrock (beta), when a `POST /anthropic/v1/sessions` request leaves out both `execution_identity` and its older name `role_arn`, three outcomes are possible: Amazon Bedrock can add a role, the session can take the agent's `execution_identity`, or the request can fail with a 400 error. A caller signed in as an IAM role should name the role to be sure of it:

```json
"execution_identity": {"type": "aws_role", "role_arn": "<role ARN>"}
```

This advice does not extend to callers signed in through an identity provider (`person_actor`), who cannot name a role.